Putting a Managed Agents deployment on pause and later lifting that pause are two separate POST requests, one to the `/pause` subpath and one to the `/unpause` subpath of `/v1/deployments/{deployment_id}`. Either request responds with a `BetaManagedAgentsDeployment`. The Anthropic TypeScript SDK exposes them in its beta namespace with names matching the subpaths, `pause` and `unpause`, under `client.beta.deployments`.

```
// POST /v1/deployments/{deployment_id}/pause
client.beta.deployments.pause(deploymentID, { ...params })

// POST /v1/deployments/{deployment_id}/unpause
client.beta.deployments.unpause(deploymentID, { ...params })
```